Dmitri administers a Linux server for a dozen web developers and has drafted a root script that loops over every home directory to wipe leftover Claude program folders. One run would finish the job, but it is the wrong way to do it.

The folders are `~/.claude/remote/srv/` and `~/.claude/remote/ccd-cli/`. Claude Desktop put its copies of the programs for SSH remote sessions there before Dmitri turned on `sshHostProgramsPreinstalled`, the key for hosts with a preinstalled remote server and Claude Code. Claude Desktop doesn't remove them, and an administrator must not delete them as root. Each SSH user removes their own copies.

Dmitri drops the script and handles the timing instead. He waits until every device that connects to the server has the key on and no work still runs from the copies. Then he messages the twelve developers, names the two folders, and asks each one to delete the copies under their own account.